Serving every one of an offering's end customers with Enterprise Frontier Safeguards (EFS) is possible on Claude Platform for one kind of offering. End customers are a business's own customers, and in this arrangement most conditions on their eligibility fall away: the only ones who must be eligible are those storing their own safety data and reviewing their own Safety Cases. This reach belongs to offerings classified as non-promptable.